**"Compacted while idle" and "a summary written while you were away"**

A Claude Code terminal line beginning `Compacted while idle, before the prompt cache expired` tells you that your long conversation was summarized during your absence. The VS Code chat panel reports the same event with text containing `a summary written while you were away`. That wording also appears in the desktop app, within a row labeled with `Claude Code notice`, and the Verbose view mode brings it up when you can't see it. All of these notices come from idle compaction.